**Q: I'm forking the Chat SDK × Claude Managed Agents quickstart. What does `ownedSession()` check, and can I drop it?**

Keep it. `ownedSession()` in `src/managed-agents.ts` is the gate for every route that touches a Managed Agents session, using the conversation ID (a session ID) sent by the browser. The ID has to pass four checks:

1. It looks like an ID.
2. It resolves.
3. It belongs to this quickstart's agent.
4. It is not archived.

When an ID fails, `/api/history` returns 404 and `runTurn` refuses the turn. The quickstart's advice for forks is to leave that function in the path of anything that takes a conversation ID from a client, since the server's credentials can see every session in the workspace.